One skill taught in "The AI-native SDLC playbook", a Claude Academy course about the software development lifecycle (SDLC), is placing institutional knowledge. The course, aimed at organizations that already use Claude Code, names three possible homes for a piece of such knowledge: CLAUDE.md, a skill, or a hook. A learner who finishes can choose which of the three a given piece belongs in.